`memo_task.md`, the Research Desk's weekly memo prompt in Anthropic's anthropics/cwc-workshops repository (a Claude Managed Agents workshop sample), tells the agent to check each watchlist company for a new 10-K or 10-Q filed since the desk's note on that company. Companies with a new SEC filing get a focused update: the agent refreshes the numbers and risk changes and updates the company's memory note. If many companies have filed, the agent limits itself to the three most significant.